**Two Ways to Limit Results in AWS Web Search: A Comparison**

The AWS Web Search plugin gives Claude up-to-date information from the web through Web Search on Amazon Bedrock AgentCore. Its marketplace listing describes two kinds of control over where results come from. One belongs to administrators and the other belongs to Claude.

Both make more sense once the path of a search is clear. A search made with the plugin runs through an AgentCore Gateway in the user's own AWS account, and AWS serves the query itself instead of passing it to a third-party search engine. That gateway is where the administrator's control is set.

| | Domain blocklist | Narrowing a search |
|---|---|---|
| Who uses it | Administrators | Claude |
| Where it is applied | On the AgentCore Gateway | To a search |
| Scope | Every search | The search being narrowed |
| What it works on | Domains | Specific domains, or a publication-date window |

The difference in scope is the main one. A domain blocklist, meaning a list of domains to be blocked, covers all searches once an administrator has placed it on the gateway. Narrowing concerns an individual search, which Claude can confine to particular domains or to a span of publication dates.

The two controls also differ in what they can act on. Domains appear in both, as something an administrator can block and as something Claude can focus on. A publication-date window is described only as an option for Claude's narrowing.